**Pending and accepted artifact invitations when the sender loses access**

An email invitation to a Claude artifact (beta on Pro, Max, Ultra, Team, and Enterprise plans) depends on its sender only while it's pending. If the person who sent it leaves your organization or loses edit access, their pending invitations stop working. People who had already accepted keep their access until someone removes them. Deleting the artifact has a wider effect: everyone who was invited loses access.